**Getting only the text out of a Claude response in Python**

*I looked at the response content and got a list with `TextBlock(text="...", type='text')` in it, full of `\n` characters. I just want to read what Claude wrote and see where it broke off.*

The `content` of a message in the Anthropic Python SDK is a list of content blocks. When the first block is a text block, the generated text sits in `message.content[0].text`:

```python
import anthropic

client = anthropic.Anthropic()
message = client.messages.create(
    model="claude-haiku-4-5",  # a legacy model
    max_tokens=4096,
    messages=[{"role": "user", "content": "Please write five stories."}],
)
print(message.content[0].text)
```

Printing it gives readable paragraphs, and the end of the output shows exactly where a truncated reply stops. To confirm that the length limit caused the cut, print `message.stop_reason` and look for `max_tokens`.